**`/resume` and background sessions in Claude Code**

`/resume` gained support for background sessions in Claude Code 2.1.144 (May 19, 2026). Sessions started with `claude --bg` or from agent view were listed alongside interactive sessions and carried a `bg` marker. The release also changed model handling on resume: a resumed session kept the model it had been using and no longer picked up a `/model` choice made in another session.